**Q: When a workload calls the Claude API with a federated token, who is it acting as? The admin who set it up?**

It acts as a service account, not as a person. An Anthropic service account (ID format `svac_...`) is a named, non-human identity that lives at the organization level. It is the principal behind two kinds of credential: a service account key, and a federated token, meaning the short-lived access token that Workload Identity Federation returns in exchange for your identity provider's JWT.

A service account differs from a human user in that it has no email, no password, and no Console login. Nobody signs in to the Claude Console as the service account. Workloads act as it by presenting one of those credentials.